Claude Sonnet 5.5 at its default effort, `high`, and Claude Opus 5.5 turned down to `low` effort cost almost the same on Anthropic's internal agentic-coding benchmark. Working without an advisor model, Claude Sonnet 5.5 reached 77.8% for $0.33 USD per attempt, and Claude Opus 5.5 reached 74.8% for $0.35 USD. Each of these results is from one attempt per task, and each scored 369 of the 370 repository tasks after a setup-check failure.